**Surely every Claude SDK tool runner validates input?**

*My Java tool is an annotated class with required fields, so I figured eager streaming was safe. A colleague says otherwise.*

Your colleague is right. With `eager_input_streaming`, the Claude API streams tool input without validating it, and several helpers of the beta tool runners don't fully close that gap. Java's annotated classes, Go's struct tags and Ruby's `BaseTool` all let a missing required field through. TypeScript's `betaTool()` and PHP's `BetaRunnableTool` hand `run`, the function that executes your tool, whatever was parsed.

With any of those five you have two options per tool: validate the input inside `run`, or leave `eager_input_streaming` off for that tool. The helpers that do reject failing input before `run` are TypeScript's `betaZodTool` and Python's `@beta_tool` on a function with typed parameters.